The same slow custom tool can accept a running result on one call and refuse it on another in the Claude Messages API. A call that Claude makes directly can be async. A call that Claude-written code makes through programmatic tool calling can't, and `status: "running"` on it yields the 400 error ``a `tool_result` for a call made by a program``. To have Claude call the tool directly, omit the `allowed_callers` field or give the tool this setting:

```json
"allowed_callers": ["direct"]
```